When people check what Claude produces, they usually verify it against something external. Their biggest barrier is a lack of domain expertise, and errors that they catch too late push them toward new discernment habits. These three findings came from asking 129 Claude Academy participants about discernment in their work with Claude, and they appear in "Anthropic Education Report: How people check Claude's work", found in the AI Fluency collection.